Fixing a typo in a Model Context Protocol (MCP) governance page and changing what the page says take different paths. The first is editorial and can land autonomously. The second is substantive: it needs group consensus first, then goes through the route in the charter's Authority & Decision Rights. The group in question is the Governance Working Group, steward of the `docs/community/` material on governance, contributor-ladder, sep-guidelines, working-interest-groups, communication, antitrust, and project policies. Pages with an outside owner, and charter pages gated to Core Maintainers, are exceptions that it cannot land itself.